`CLAUDE_CODE_DISABLE_BEDROCK_CONTENT_TYPE_GUARD`, set to `1` in Claude Code v2.1.208 or later, skips a check on Amazon Bedrock streaming responses. The check confirms that the response carries the `application/vnd.amazon.eventstream` content-type. Without the environment variable, a response with some other content-type makes Claude Code fail the request with an error that names the type, which is a sign that a gateway or proxy is transforming the response. The recommended fix is not this variable. Configure the gateway to forward the `Content-Type` header and the body unmodified.